**Files API storage and authentication**

The Files API, which downloads documents that Claude Skills create, holds those files only temporarily on Anthropic's servers, according to the Claude Skills Cookbook (skills/README.md in anthropics/claude-cookbooks). The cookbook says downloaded files should be saved to the local `outputs/` directory, the folder its project structure sets aside for generated files. For authentication, the Files API uses the same API key as the Messages API.